**`input_examples` in a Claude API tool definition**

`input_examples` is an optional field holding an array of example input objects that show Claude how to use a tool. The examples are schema-validated, so each one must be valid under the tool's `input_schema`. A clear `description` remains the higher priority. The field is worth considering when a tool has complex inputs, nested objects, or parameters that are sensitive to format.